**Q: Mid-conversation system messages are stable, so I assume the `clear_at` variant works out of the box too?**

It needs an opt-in. Ordinary mid-conversation system messages (`role: "system"` entries within the Messages API `messages` array) are stable, but turn-scoped ones, which use `clear_at` so that the model receives them for only one turn, are in beta. Send the beta header `mid-conversation-system-clear-at-2026-08-21` to use them.

Availability is otherwise the same as for other mid-conversation system messages. The models include Claude Opus 5.6, Claude Sonnet 5.6 and Claude Haiku 5.5. The platforms are the Claude API, Amazon Bedrock (on bedrock-runtime, through InvokeModel only and not Converse), Claude Platform on AWS, Claude Models on Google Cloud and Microsoft Foundry.